**Should I retry a `permission_error` from the Claude API, or is something misconfigured on our side?**

Don't retry it. A `permission_error` arrives with HTTP 403 Forbidden and is not retryable, so sending the same request again won't help. One cause is that the organization or workspace behind your credential is not allowed to perform the operation you called. The place to look is the Console: check your organization's access and the settings of the workspace. Keep this separate from a 401 `authentication_error`, which points to a missing, invalid or revoked API key. A 403 concerns what the credential's organization or workspace is permitted to do.